**iTerm2's Enable mouse reporting and Claude Code**

Enable mouse reporting is a per-profile iTerm2 setting, found under Settings → Profiles → Terminal, that lets the terminal forward mouse events to Claude Code. Fullscreen rendering, a research-preview mode of the Claude Code CLI, depends on those events for mouse wheel scrolling. Most terminals forward them whenever an application asks, but in iTerm2 the option has to be on. Click-to-expand, which opens collapsed tool results, and text selection need the same setting.